**`MEMORY.md`, the Claude Code auto memory index**

`~/.claude/projects/<project>/memory/MEMORY.md` is the index for auto memory, the notes Claude saves across Claude Code sessions. The index points to topic files, which contain the detail. While auto memory is on, Claude Code loads the first 200 lines of this file at session start, with a cap of 25KB. Claude creates the file and keeps it updated as it works, and you are free to edit or delete it.